Tomás, a freelance developer, set a calendar alarm for the day an outgoing Model Context Protocol (MCP) feature would reach the end of its waiting period. The day passed, a new specification revision shipped, and the feature was still there. He suspects that the retirement was cancelled or forgotten.

Neither conclusion follows. Under SEP-2596, MCP's feature lifecycle policy (created 2026-04-17), the minimum deprecation window is the time a feature must stay Deprecated before it is eligible for removal. Nothing is deleted automatically when the window ends. A feature may remain Deprecated, without removal, for much longer, because the Core Maintainers decide on removal at their discretion during release preparation.

Tomás should keep treating the feature as Deprecated and follow its migration path. Cancelling the retirement would mean restoring the feature to Active, which requires a SEP, the proposal used for specification changes.